The ux-copy skill in Anthropic's Design plugin closes with three tips for people requesting interface text. Be specific about context: "Error message when payment fails" is better than "error message". Share the brand voice, with a description such as "We're professional but warm", so the tone can be matched. Consider the user's emotional state, because error messages need empathy and success messages can celebrate.